# Local review and cloud review in Claude Code

Claude Code offers code review at two levels. The `/code-review` command performs a local review, and `/code-review ultra` launches ultrareview, a research preview feature that requires signing in with a claude.ai account. Three differences between them explain why they suit different moments in development.

The first is location. `/code-review` works locally, inside your session. Ultrareview runs in a cloud sandbox on Anthropic's infrastructure, as a background task, which leaves your terminal free for other work. Where ultrareview isn't available because Claude Code runs through Amazon Bedrock, Google Cloud's Agent Platform, or Microsoft Foundry, typing `/code-review ultra` produces a local review. The same happens on Team and Enterprise plans with a Claude Code version older than v2.1.321.

The second is depth. How thoroughly the local command looks depends on its effort argument. Ultrareview takes another approach: a fleet of reviewer agents explores the change in parallel, and every finding it reports has been independently reproduced and verified.

The third is time. A local review finishes in anything from seconds to a few minutes. An ultrareview needs roughly 5 to 15 minutes, and `/tasks` shows it while it is in progress.

These differences place the commands at separate stages. A review that returns within minutes suits the period when code is still changing, so `/code-review` is best for quick feedback while iterating. A slower review with verified findings suits the end of the work, so `/code-review ultra` is best for pre-merge confidence on substantial changes.